A dance-studio app lets students ask Claude about class schedules and keeps a per-student record on Claude Platform. To save a database lookup, the developer wants to drop each student's date of birth and injury notes into that record's free-form field, reasoning that the studio's own encryption key will cover it.

The record is a user profile, and the free-form field is `metadata`. Customer-managed encryption keys (CMEK) don't reach it: profile fields such as `name` and `metadata` are encrypted with Anthropic's key even in an organization that uses CMEK. Anthropic's guidance is not to store sensitive personal data in profile `metadata`.

User profiles stay available under CMEK, so the app can keep using them. The birth dates and injury notes should remain in the studio's own database.